The active or default profile on disk is the final entry in the credential order of `ant`, the Anthropic CLI. That order is first match wins, so this profile authenticates a Claude API request only after every earlier step has come up empty: an API key, an auth token, a profile named by `--profile` or `ANTHROPIC_PROFILE`, Workload Identity Federation environment variables, and the platform settings for Google Cloud, AWS, Microsoft Foundry and Amazon Bedrock.